On a Monday morning, a site reliability engineer restarts his computer and gets ready to run a workflow locally for a patch he began last week. He cannot remember whether his container software came back up after the restart.

The contributing guide for Claude Code Base Action lists this under common issues: Docker must be running before `act` is used. The project relies on Docker for running GitHub Actions locally, and `act`, from `nektos/act`, is the tool involved in those local runs. The check the guide gives is one command:

```bash
docker ps
```

He runs it before calling `act`. The same check is useful ahead of `./test-local.sh`, the project's integration test script, because that script runs the GitHub Action workflow locally using Docker.